Jun works in VS Code and often wants Claude to look at four files and a folder at once. He types each path into the chat by hand and regularly misspells one.

Claude Code 2.1.327 (November 17, 2026) added "Claude Code: Add to Chat" to the right-click menu of the VS Code Explorer. Jun selects the files and folders in the Explorer, right-clicks, and chooses that entry. It @-mentions the selection in the chat, meaning that each selected file and folder is referenced there without any typing.

The same release also removed unused tools from the VS Code IDE connection: openFile, saveDocument, getOpenEditors and related tools. Anyone who notices those names missing from the IDE connection after updating is seeing this deliberate removal.